Chat logs, copy-paste buffers and subagent prompts are all places where an MCP state handle, the ID a tool returns to name server-side state, will turn up. A server with authentication therefore should not treat whoever presents the string as entitled to the state behind it. Each call should be checked against both the handle and the caller's authorization, written `(handle, auth_context)`. This advice for authenticated Model Context Protocol servers comes from the non-normative server guidance in SEP-2567, created 2026-03-11.